**Handoff memo: taking over our Microsoft Foundry deployment**

You are inheriting our self-hosted Claude Managed Agents servers, which send model calls to Microsoft Foundry (`inference.provider` is `foundry`). The request you will see most often is an agent author asking for a Claude model that came out after the server release we run. The server can use such a model, and the steps depend on the provider value. Here is what applies to ours.

First, add the model to `model_id_overrides` in the settings file. Agents refer to models by Claude API ID, and our Foundry account uses those same IDs. It is tempting to conclude that there is nothing to override. The addition is required anyway: map the Claude API ID to itself. The same rule holds for `vertex`, the Google Cloud provider.

Second, expect `system.message` events to be off for the newer model. That default applies to any model newer than the server's release, and it is the same on all five providers: `anthropic`, `bedrock`, `vertex`, `foundry` and `gateway`. Moving to another provider would not change it. If an author wants those events, review `system_message_supported` before enabling anything. It belongs to the model entry, a per-model entry in the server's settings.

Third, if you do add a model entry, give it an `effort_default`. Without one, the newer model can pick up the default effort level of an earlier model. `effort_default` and `system_message_supported` are the two entry settings to think through for each new model.

Finally, restart the servers after any settings change.